A research agent on the Claude API runs for hours and resumes after each deploy. On startup it reloads the saved messages exactly, then rebuilds the system prompt and tool list from current configuration. The first request after every restart has trouble with its earlier reasoning.

Restoring messages alone is not enough for preserved thinking. Its prefix check verifies that the conversation before a replayed `thinking` block is unchanged, including `system` and `tools`. When both are re-rendered and messages are untouched, the break is `system_and_tools_changed`, kind `multiple`. A connector landing on the second request causes the same result.

Inspect startup, resume, and reconnect paths for code that derives either value again. Then save the prompt and tool text with the conversation as first sent, and replay that stored text across restarts. Do the same across model switches, since a switch is not a boundary for re-rendering.